The inventory-planner skill in Anthropic's small-business plugin tells Claude to round a reorder quantity up to the pack size. There is one exception: if rounding up would overshoot 90 days of cover at the sizing velocity (the 28-day sales rate), Claude is to round down and say so. The check adds stock on hand to the units ordered, divides the sum by the sizing velocity, and compares the resulting days with the 90-day ceiling.